**Sessions that outlast the retention period**

Ines, an administrator at an architecture firm, set Claude's idle Slack conversations to expire after 60 days. A contractor's direct messages with Claude from half a year ago weren't affected, and she suspects a fault.

The Enterprise plan's **Retention period for Claude Tag sessions** has limits that explain this. It doesn't cover one-to-one direct message sessions that a member starts while their Claude account is connected through another organization or a personal plan, which was the contractor's situation. It doesn't cover the earlier Claude in Slack either.

Some sessions can also stay past the period. Examples are sessions from early access, runs of older routines (scheduled or run-once tasks), and coding sessions that Claude starts on a member's own account from a direct message. Deleting itself can take up to 30 additional days.